**Decision guide: does the "Back to Individual Contributor (IC)" webinar match your question?**

"Back to Individual Contributor (IC)" is a one-hour session in the Guest Lecture Series on Engineering Leadership, listed on Anthropic's claude.com site for December 17, 2026, 5:00–6:00 PM PT. IC stands for individual contributor, the track that the session sets beside the manager track. The announced topics can be matched to an engineer's situation as follows.

- **You manage people and are considering an IC role.** The session is meant to help attendees judge whether a move between IC and manager suits their current position.
- **You are an IC considering management.** The same topic applies, because the move is to be considered in either direction.
- **You want to know what the senior IC role is like now.** The listing says attendees will leave with a picture of being a senior IC in the AI era.
- **You are interested in how AI agents affect the two tracks.** One topic is how a senior IC can scale their judgment through agents instead of headcount, and how this alters the dynamic between ICs and managers.
- **You lead without a team under you.** Another topic is good engineering leadership when code is cheap, covering what to measure, how to review and how to influence others from that position.

One condition applies to all of these. The speaker, Ryan Law of Grab, gives his own views, and the listing states that they don't represent Anthropic.